Three numbers govern Slack reminders in Anthropic's Regulatory Counsel plugin: 30, 21 and 7. Thirty days before the due date is the window for `partial`, `full`, `new-policy` and `none` gaps. Twenty-one days applies to `comment-decision` items, since comment drafting windows are shorter. Seven days must have passed without a reminder before another is offered. Only "open" or "in-progress" entries qualify, and every message is previewed and waits for the user's confirmation. The rules form the due-date reminder logic of the regulatory-legal gap-surfacer skill, applied during the status report and the scheduled agent.